Some effects of a workspace change reach past the workspace itself. Take an organization with several Claude Platform workspaces that shares Claude Code data through the Development Partner Program. If just one workspace loses Anthropic Human Review (an Anthropic team looking at safety monitoring findings) the sharing stops organization-wide. Turning on Enterprise Frontier Safeguards (EFS) for that one workspace is a change that switches Human Review off.